Lena is designing a details panel for her team's admin tool. It should show everything the Claude API reports about a memory reorganization job, and she needs the list of fields.

The job is a dream, an asynchronous job that reads a memory store and past sessions and writes a reorganized version of the store. The Get a Dream endpoint, `GET /v1/dreams/{dream_id}`, returns a `BetaDream` object. Its example response contains:

- `id`, `type` (`"dream"`) and `status` (for example `"pending"`)
- the timestamps `created_at`, `ended_at` and `archived_at`
- `error`, with `message` and `type`
- `inputs`, `outputs` and `output_behavior`
- `instructions` and `session_id`
- `model`, with `id` and `speed` (shown as `"standard"`)
- `usage`, with token counts

Lena can map each field to a row in the panel. Since the Dreams API is in research preview, the response shape may change without the deprecation period that stable endpoints have.